**Pinning `subject_prefix` to an Okta Client ID**

`subject_prefix`, inside the `match` block of a Workload Identity Federation rule for the Claude API, should hold the Okta service app's full Client ID with no trailing `*`. Okta puts that Client ID in the `sub` claim of tokens issued through `client_credentials`, so this value pins the rule to the exact app. A rule's `match` block with a pinned ID looks like this:

```json
"match": {
  "subject_prefix": "0oa1b2c3d4e5f6g7h8i9",
  "audience": "https://api.anthropic.com"
}
```